Deciding which deals deserve attention first, which ones carry risk and what to do about them this week amounts to a pipeline health analysis. In Claude Cowork, the Sales plugin has a skill for that purpose, which returns prioritized deals, risk flags and an action plan for the week. The skill is named `/pipeline-review`, and using it requires the plugin, which an admin who manages plugins may not have made available yet.